One failed replay led to a playbook fix in the fictional web-shop run that Anthropic ships with its On-Call Kit. The failure generated a proposed change to `card-declines.md`, the reference file for card-decline incidents; once that change went in, the setup cleared its gate. Testing drafted playbooks against incidents that were reserved and never mined, then grading them in `replay-results.md`, is the job of Phase 3, which the kit names Validate.